**Logs page and Usage page in the Claude Console**

The Logs page (platform.claude.com/logs) and the Usage page (platform.claude.com/usage) are two areas of the Claude Console for monitoring the activity of Claude API keys, the credentials that give access to the Claude API. Anthropic recommends reviewing both of them regularly as part of keeping keys secure. Close monitoring matters because anyone who obtains and uses a key incurs charges on the account that owns it.